A reviewer notices that many ways of configuring his application leave a security check inactive, including an obvious switch that says it turns the check off. He wants to know which ones deserve a report.

The Claude Security plugin's configuration interaction audit starts broadly: every option assignment where enforcement does not run, or runs vacuously (the check executes but is made trivially true), is a candidate disabling combination. Claude then screens out two groups. One is assignments involving a self-describing disable switch for the feature, since that effect is the documented intent. The other is combinations whose joint effect is known because it is rejected, warned about, or documented.

For each survivor, Claude computes the minimal disabling set. A finding needs a set of size two or more, where no single option's value alone produces the effect.